**Managed Agents, Python: list session events without streaming?**

*Want to poll. No SSE. Possible?*

Yes. Besides the server-sent events stream, the Anthropic Python SDK has a beta `list` method for the events of a Claude Managed Agents session. Pass the session's ID, then iterate over the `data` attribute of the response. Every event carries a `type` and an `id`:

```python
events = client.beta.sessions.events.list(
    session_id=session.id,
)
for event in events.data:
    print(f"{event.type}: {event.id}")
```

Here `client` is an `anthropic.Anthropic()` instance and `session` is a session that you have already created. The `type` tells you what happened, with values such as `agent.message`, `agent.custom_tool_use` or `session.status_idle`. The `id` is the value that you send back when you answer a custom tool call.